**Time zone for `starting_at` in the Claude Code Analytics API**

*I figured `starting_at` followed my local time. Does it? And should I send a full timestamp?*

It uses UTC, as do all dates in the Claude Code Analytics API. Send a plain date in YYYY-MM-DD format, such as `starting_at=2025-09-08`. That value represents midnight UTC for that day, and the request returns metrics for that single day only.

The `date` field in the response is also UTC, written as an RFC 3339 timestamp:

```json
"date": "2025-09-08T00:00:00Z"
```

If your team's local time differs from UTC, the reported day won't line up with your local calendar day, so label dashboard dates as UTC.